**Keeping every content block from a Claude response**

A response from the Claude API can contain several blocks when tools are in play, and a helper that pulls out just the text leaves the rest behind. An application that must spot tool requests and save complete replies in its history needs all of those blocks. The fix in Python is to hand back the unmodified result of the SDK call, where `params` holds the request parameters:

```python
message = client.messages.create(**params)
return message
```

A tool-ready `chat` function therefore returns the complete message object.